**Confirming the organization on an Enterprise Admin Console device**

An administrator who copied a user's Claude Desktop on third-party (3P) data, and then hears that chats, tasks, Code sessions, or projects are missing, needs to know whether both devices are on the same organization. For devices that take their configuration from the Enterprise Admin Console, the answer is visible in the app. Compare the organization name on the new device with the one on the old device, and treat any difference as a problem to correct. The name appears in the account menu, at the bottom of the sidebar.